**`tunnel_token_revealed` (Claude Compliance API activity)**

`tunnel_token_revealed` is an activity type returned by the Compliance API endpoint `GET /v1/compliance/activities`. It records that the Cloudflare connector secret for a tunnel was revealed to the caller. The `TunnelTokenRevealed` object includes two string identifiers, `tunnel_id` for the tunnel and `tunnel_token_id` for the tunnel token, along with an `actor`.